A supply officer orders stock from one month's report at a time and keeps being surprised by surges in chest illness. Looking across several months helped the International Rescue Committee (IRC) with that problem. The dashboards that it built with Claude Enterprise allow multi-month trend analysis, which used to be impossible when data was reviewed one month at a time. With it, the team caught an early spike in respiratory infections in February 2026, with more than 25,000 pneumonia cases in a single month. The team traced the spike to unusually warm, dusty harmattan winds arriving ahead of the usual seasonal peaks. The finding informed the IRC's staffing and supply planning, and the team can anticipate surges and plan staffing, supplies and outreach accordingly.